**Q: I handle networking for our Claude for Government rollout. My notes say that Claude Desktop pulls its model list from `downloads.claude.ai`. Still accurate?**

That depends on the app version. Claude for Government release 2026.09.15.1 changed where Claude Desktop looks for Anthropic's published model catalog, which holds model names, descriptions and effort options. Starting with the first Claude Desktop release that supports the setting, the app asks your Claude for Government host for the catalog instead of `downloads.claude.ai`. If the host has no copy, the app keeps using the catalog it already has. The change covered the model catalog lookup specifically, and it applies only from that supporting Claude Desktop release onward.